**Troubleshooting: the wrong Claude Platform tool for the job**

Each entry below describes a mismatch between a task and the tools an application gave Claude through the Claude API.

**Symptom: a user pasted a link, but the request only enables web search.**
Searching is a different activity from reading a named page. Add the web fetch tool (basic version `web_fetch_20250910`), which pulls in the content of specific URLs and augments Claude's context with that live material.

**Symptom: tool search was enabled in the hope of getting information from the internet.**
The tool search tool is for discovering tools and loading them on demand. For web results with citations, the right choice is the web search tool (basic version `web_search_20250305`).

**Symptom: the team wants Claude to pick up tools only as a task needs them.**
On-demand discovery and loading is the purpose of the tool search tool, so this is the case it fits.

**Symptom: the task asks for statistics over a dataset and a generated file, but only web tools are enabled.**
The web tools exist to retrieve content. The code execution tool is the one meant for analyzing data, producing files and refining a solution over several attempts.

**Symptom: the workflow needs a shell script as well as Python.**
No second tool is required. The code execution tool's sandboxed container runs both Bash and Python code.

**Symptom: the API rejects a request that combines code execution with `web_search_20260209`.**
Alongside the `_20260209` and later versions of web search and web fetch, the API accepts only `code_execution_20260120` or later. Update the code execution version in the request.